**Finding when a cost row's time bucket begins**

To see when a user's spend occurred in the legacy Claude Enterprise per-user cost report, split the report into time buckets by sending `bucket_width` (and `ending_at`, which becomes required) to `GET /v1/organizations/analytics/user_cost_report`. Every row then covers one UTC bucket, and the moment that bucket opens, counted inclusively and written in RFC 3339 format, appears in the row's `starting_at` field. Leave `bucket_width` out and there is no bucket to describe, so `starting_at` comes back null.

```bash
curl -G https://api.anthropic.com/v1/organizations/analytics/user_cost_report \
    -H 'anthropic-version: 2026-10-21' \
    -H "Authorization: Bearer $ANTHROPIC_API_KEY" \
    -d 'starting_at=2026-09-01T00:00:00Z' \
    -d 'ending_at=2026-09-08T00:00:00Z' \
    -d 'bucket_width=1d'
```